# How to limit and verify a Claude Code job on Google Cloud's Agent Platform

These steps apply to Claude Code for GitLab CI/CD, a beta integration that GitLab maintains, in a job that reaches Claude through Google Cloud's Agent Platform.

1. **Set the provider's variables and skip the API key.** `ANTHROPIC_API_KEY` is needed only for the Claude API. Google Cloud's Agent Platform uses project and region variables, and Amazon Bedrock likewise uses its own environment, such as `AWS_REGION`.

2. **Print the supported options.** Flags and parameters may differ between versions of `@anthropic-ai/claude-code`. Running `claude --help` inside the job shows what the installed version accepts.

3. **Cap the iterations.** Add `--max-turns` to the `claude` command to limit the number of back-and-forth iterations.

4. **Cap the elapsed time.** Add `timeout` to the job. This is a GitLab keyword and not a Claude Code flag, and it limits the total execution time of the job.

The excerpt below omits installation and credential setup, and the turn limit of 8 is an example value.

```yaml
claude-vertex:
  stage: ai
  timeout: 30m
  script:
    - claude --help
    - claude -p "Review this MR" --max-turns 8
  variables:
    CLOUD_ML_REGION: "us-east5"
    CLAUDE_CODE_USE_VERTEX: "1"
    ANTHROPIC_VERTEX_PROJECT_ID: "$GCP_PROJECT_ID"
```

5. **Handle an authentication error.** On Google Cloud's Agent Platform or Amazon Bedrock, verify the OIDC or Workload Identity Federation setup through which the job gets its cloud access, then role impersonation and the secret names. Finish by confirming the region and the model's availability.